**Q: I figured that once I give Claude a document, users will obviously understand the answers come from it. Do I really need anything extra?**

Users often won't understand that. When Claude answers from documents you provided and nothing marks the sources, people see the response as coming from Claude's memory, and they may assume it was pulled from training data. They have no means of checking the information, and no signal that it rests on the particular documents you supplied. Claude's citations feature addresses exactly this gap. With citations enabled on a document, Claude identifies the exact source material it used to generate each part of its response, and you can display that material to users so they can verify the answer against the document.